A data team's assistant turns plain-English questions into SQL with Claude Sonnet 4.6. Responses feel slower than analysts expected, and the request contains nothing but the model, the token limit and the messages.

The missing field is effort, which controls how many tokens Claude spends. Claude Sonnet 4.6 defaults to `high`, so set effort explicitly to avoid unexpected latency. The recommended level is `medium`, the best balance of speed, cost and performance for most applications. It suits agentic coding, tool-heavy workflows and code generation, which includes writing queries. With the Python SDK:

```python
client = anthropic.Anthropic()

response = client.messages.create(
    model="claude-sonnet-4-6",
    max_tokens=4096,
    messages=[
        {"role": "user", "content": "Write SQL for weekly signups by country."}
    ],
    output_config={"effort": "medium"},
)
```